Taking Luminance or Kira extraction results directly into diligence findings is allowed under one condition in the corporate-legal plugin of Anthropic's `claude-for-legal` repository: the practice profile at `~/.claude/plugins/config/claude-for-legal/corporate-legal/CLAUDE.md` has to say so. The `ai-tool-handoff` skill, which manages the handoff to those bulk-review tools and the quality check afterward, calls this trust level "Use as-is" and remarks of it, "it's rare."